**I created a dream and half the response is null. Shouldn't the new store be in there?**

Not yet. A dream in Claude Managed Agents (research preview) reorganizes memory asynchronously, so creation returns the full `dream` resource with `status: "pending"`:

```json
{
  "type": "dream",
  "id": "drm_01AbCDefGhIjKlMnOpQrStUv",
  "status": "pending",
  "inputs": [
    { "type": "memory_store", "memory_store_id": "memstore_01Hx..." },
    { "type": "sessions", "session_ids": ["sesn_01...", "sesn_02..."] }
  ],
  "outputs": [],
  "model": { "id": "claude-opus-5-6" },
  "instructions": "Focus on coding-style preferences; ignore one-off debugging notes.",
  "session_id": null,
  "created_at": "2026-04-29T17:04:10Z",
  "ended_at": null,
  "archived_at": null,
  "usage": {
    "input_tokens": 0,
    "output_tokens": 0,
    "cache_read_input_tokens": 0,
    "cache_creation_input_tokens": 0
  },
  "error": null
}
```

At this stage `outputs` is empty, all four `usage` counters read 0, and `session_id`, `ended_at`, `archived_at` and `error` are null. The ID begins with `drm_`, and `model` comes back as an object with an `id`.